**One of our analysts reviewed the extracted business rules and marked a few `discuss`. Am I right that modernize-brief won't treat those as settled behavior?**

Yes. In the code-modernization plugin, `/code-modernization:modernize-review` records a person's verdicts on individual rules in `RULE_REVIEWS.json` and `RULE_REVIEWS.md`. When those files exist, the modernize-brief command never places a rule marked `wrong` or `discuss` in the Modernization Brief's Behavior Contract (the rules that must be proven equivalent) as settled behavior. Each such rule appears in section 7 of the brief as an open question, together with the reviewer's note, and the phase that covers the rule's module is blocked on that question. Rules your analyst marked `confirmed` count as confirmed by a person.